Editors using a science newsletter's drafting app make two kinds of request: find recent developments on a topic, and read a particular article or PDF in full. The developer had planned to write a scraper for both.

Two server tools on the Claude API cover them, running on Anthropic's infrastructure with no handler code. The web search tool looks for information beyond the knowledge cutoff and returns cited sources. The web fetch tool (`web_fetch`) retrieves the full content of specified webpages and PDF documents. Open questions call for search, and a known address calls for fetch. This Python SDK request gives Claude Opus 5.6 web search:

```python
import anthropic

client = anthropic.Anthropic()
response = client.messages.create(
    model="claude-opus-5-6",
    max_tokens=4096,
    tools=[{"type": "web_search_20260209", "name": "web_search"}],
    messages=[{"role": "user", "content": "What is the latest on the Mars rover?"}],
)
```

The cited results come back in the same response.